An irreversible pin is the price of returning to a known good plugin version in the Claude Plugins API. A team might accept it after several uploads have all ended in `registration_pending`, with skills left unregistered, and further retries have been abandoned. Provided that an older version worked, serving it again causes the server to redo registration for its skills. The way to do this is to set the plugin's `served_version_id` to that older version.